The financial-statements skill in Anthropic's finance plugin describes how certain balance sheet items are presented. Accounts receivable is shown net of the allowance for credit losses (ASC 326), and property and equipment is shown net of accumulated depreciation. Goodwill is not amortized but is tested for impairment annually (ASC 350). For leases, right-of-use assets and lease liabilities are recognized for both operating and finance leases (ASC 842).